# Decision guide: pinning `@zoom/appssdk` in a Zoom App

The Zoom Apps SDK is distributed on NPM under the name `@zoom/appssdk`. The partner-built Zoom plugin for Claude, kept in the GitHub repository anthropics/knowledge-work-plugins, includes a zoom-apps-sdk skill whose SDK version migration guide covers which release to use and how tightly to pin it in package.json.

**Which release?** The guide recommends v0.16.26 or later, which it calls the latest stable version, and declares it this way:

```json
{
  "dependencies": {
    "@zoom/appssdk": "^0.16.26"
  }
}
```

**How tightly?** A pinning strategy is the form of the version string in package.json. The guide names three and assigns each a level of risk.

- If the app is in production or stability is critical, use the exact strategy, `"0.16.26"`. It carries the lowest risk.
- If the app has no such special demand, use the patch strategy, `"~0.16.26"`. Its risk is low, and the guide suggests it for most apps.
- If the app is in active development, use the minor strategy, `"^0.16.26"`. Its risk is medium.

The declaration shown above is therefore the minor strategy. The official sample repository zoomapps-sample-js uses the same `^0.16.26` string, and the guide lists that repository as current and as the best reference among Zoom's Zoom Apps samples.

**Where are releases described?** The SDK's changelog is on the releases page of the GitHub repository zoom/appssdk, at https://github.com/zoom/appssdk/releases. The package page is https://www.npmjs.com/package/@zoom/appssdk.